**`CLAUDE_CODE_WEBFETCH_DEADLINE_MS`**

`CLAUDE_CODE_WEBFETCH_DEADLINE_MS` changes the time limit on downloads made by WebFetch, the Claude Code tool that looks things up on web pages. Without it, a WebFetch download fails after five minutes, and Claude reports that the download ran out of time. Set the variable when you want a limit other than five minutes.